A shrinking disk that still has some room can be relieved by deleting old session volumes in self-hosted Claude Managed Agents on Docker Compose. The deletion can't be undone, so prepare first. Copy out anything you want from sessions that you've finished with or that are past the idle limit, and use your API client to archive the finished ones. A stack with a custom project name needs that name exported as `COMPOSE_PROJECT_NAME`. From the directory with `docker-compose.yml`, this command clears the volumes of archived and idle-expired sessions:

```bash
docker compose exec sandbox cma-clean-workspaces now
```